A QA tester updates Anthropic Sandbox Runtime (srt) on her Windows test machine. Nothing runs afterwards, and the message says the sandbox was set up by a different release.

The Windows install records a setup version. The release that keeps write grants on project directories between sessions raised it from 2 to 3. Until the install is re-run, `initialize()` and `checkDependencies()` report the mismatch and say to re-run it, and nothing is granted or run.

She runs the install once more and approves one UAC prompt:

```powershell
npx @anthropic-ai/sandbox-runtime windows-install
```

It upgrades the existing install in place, so nothing has to be uninstalled first. According to the srt README, this is the only reinstall that release asks for.